**Customer-owned storage as a home for Transcripts and Safety Cases**

Customer-owned storage, part of Enterprise Frontier Safeguards (EFS, in beta), keeps a workspace's Sealed Safety Data in a bucket in your own cloud account. That bucket can also receive the workspace's Transcripts and Safety Cases. Setting this up takes two steps in order: confirm that the bucket is able to receive them, and then select it for the workspace. The two kinds of file share one destination and are chosen together, so you can't pick Transcripts alone or Safety Cases alone.